One shared history serves all the models in a multi-model Claude API application that uses preserved thinking, the replay of signed thinking blocks from earlier turns. A primary model, a fallback and a cheaper route are all sent the same content, and nothing is reshaped per model. The only permitted difference is leaving out `role: "system"` messages when the target model rejects them. Apart from that case, every request carries the same `messages`.